A launch announcement is due out this afternoon, and Jonas, the communications manager, has to confirm that it passes the team's checklist. The last reviewer replied "looks fine," which gave him nothing to verify.

Claude Tag can review a single document from a Slack message. Jonas names the document and the checklist in the channel where the review is happening:

```text
@Claude review the launch announcement doc against the review checklist, and post one finding per item: met, not met, or unclear, plus the section you based each call on.
```

Claude reads both files from the channel's connected docs tool and posts the findings in the thread. The closing request, for the section behind each call, is what makes the result checkable: Jonas can open the passage Claude read and judge each verdict for himself.